A team wants a notification whenever its recurring agent is paused and whenever a scheduled trigger succeeds or fails. Claude Managed Agents (beta) pushes both kinds of news by webhook. Following the agent's actual work is a different job: for that, watch the session events of the session that was started, using the event stream or webhooks. The webhook categories for the first two needs are Deployment events, for a scheduled deployment's lifecycle, and Deployment run events, for run outcomes.